A `MessageSelector` block in Claude Code's `keybindings.json` changes a key for the rewind menu's message list and for no other list. The context has no actions of its own, so the block binds a Select action. This configuration binds `o` to `select:accept`, which makes `o` pick the highlighted message:

```json
{
  "bindings": [
    {
      "context": "MessageSelector",
      "bindings": {
        "o": "select:accept"
      }
    }
  ]
}
```